A platform engineer manages her company's Anthropic organization with Terraform and wants her configuration to read what a particular role is allowed to do. The Anthropic Terraform provider, installed from the source address `anthropics/anthropic`, includes a data source for this: `anthropic_beta_rbac_role_permissions`. It lists the permissions of an RBAC (role-based access control) role. Its one required argument is `rbac_role_id`, a String holding the ID of the RBAC Role.

```hcl
variable "rbac_role_id" {
  type = string
}

data "anthropic_beta_rbac_role_permissions" "role" {
  rbac_role_id = var.rbac_role_id
}
```

The provider is in public beta, and Anthropic notes that there may be breaking changes that require updates to a configuration as development continues.